The `description` field of a Claude tool definition is plain text that tells Claude about the tool. A well-written one covers four things: the job the tool performs, the situations that call for it, the data that comes back, and the meaning of every parameter. This definition falls short:

```json
{
  "name": "get_stock_price",
  "description": "Gets the stock price for a ticker.",
  "input_schema": {
    "type": "object",
    "properties": {"ticker": {"type": "string"}},
    "required": ["ticker"]
  }
}
```

Its single sentence is too brief, and `ticker` has no description at all, so Claude is left with many open questions about how the tool behaves and how to use it.